**Keeping claude.ai connectors out of a cloud session**

Blocking claude.ai connectors (MCP servers from claude.ai) in Claude Code cloud sessions calls for naming what is permitted instead of what is forbidden. Denying a connector by its address can miss, because the address the cloud host uses when passing it in can differ from the one you wrote, and the same mismatch affects allowing a connector by URL. The fix is an allowlist limited to managed settings, for example in server-managed settings, whose entries cover only your own servers by `serverUrl` or `serverCommand`.